Dimensional modeling, shift-left testing, and freshness and completeness checks on critical pipelines remain in force when agents do the analytics, Anthropic says. What matters most for agent accuracy, in the company's view, is the strength of a warehouse's tables, tests, transforms and data models, together with the metadata that describes them. Anthropic groups these under the term "data foundations" in "How Anthropic enables self-service data analytics with Claude", published in June 2026.